# Before and after: getting the date out of the system prompt

**Before.** A scheduling assistant on the Claude API rebuilt `system` for each request, inserting today's date and the latest copy of a house-rules file. On a model with preserved thinking, that pattern changes content that precedes Claude's earlier thinking and can invalidate it. The affected models are Claude Fable (`claude-fable-5-2`, `claude-fable-5-1`), Claude Mythos (`claude-mythos-5-2`, `claude-mythos-5-1`), Claude Opus (`claude-opus-5-6`, `claude-opus-5-5`), Claude Sonnet (`claude-sonnet-5-6`, `claude-sonnet-5-5`), and Claude Haiku (`claude-haiku-5-5`), and the feature is stable.

**After: the date.** The assistant builds `system` and the first message once and resends them unchanged. A new date gets its own text block in the user message about to be sent, after any tool results:

```json
{
  "role": "user",
  "content": [
    { "type": "text", "text": "Environment update: today is now Tuesday." },
    { "type": "text", "text": "What is left on my calendar?" }
  ]
}
```

The date is stated only when it changes. The block is saved with its message so that later requests send the same content.

**After: the house rules.** Only the operator controls this file, so on a model that accepts system messages it can go in a `role: "system"` message. It is loaded once, and each revised version is appended. Old versions stay as written, because deleting or rewording a system message invalidates the thinking after it, and nothing is sent while the rules are unchanged. A reminder for a single turn would use a system message that clears itself.

Other files are handled by trust. One that the user expects Claude to follow can go in a user message, and one that the user wouldn't expect Claude to trust goes only in a `tool_result` block, starting with its first version.